**Q: We're still on Claude Opus 5 and Claude Sonnet 5. Should I build a timer that sends tiny requests to keep the prompt cache warm?**

Skip it on those two models and use the 1-hour cache duration. Anthropic measured keep-alive requests, sent with `max_tokens: 1` to refresh the 5-minute cache, on a triage job on August 23, 2026. On Claude Sonnet 5 they cost 7.7% less than the 1-hour setting with 5% of turns paused and about the same with 10%. On Claude Opus 5 no difference was measurable at either share. Both models cost more with keep-alives when a pause of 6 minutes or more came before every turn. Claude Opus 5.5 and Claude Sonnet 5.5 measured differently.